**Deciding whether a thread error deserves an alarm**

An error on a thread's own stream doesn't always mean lost work in a Claude Managed Agents workflow run (beta). After rate limiting or an overloaded model, the thread can get a `session.error` whose type is `model_overloaded_error` or `model_rate_limited_error`, and the thread may be either still working or already failed. The server's ongoing attempts show as `retrying`, and a failed thread shows as `exhausted`. The field holding those values is `retry_status.type`.